**Interview notes: a platform engineer on offering Claude's text editor tool internally**

*What does the tool give your teams?* It lets Claude view, create and edit text files, so Claude works on the code base directly instead of only suggesting changes. That covers everything from debugging to automated documentation. Teams can build it into an IDE or other development tool, set up a code review system in which Claude makes the improvements, create a debugging assistant that diagnoses and fixes issues, or convert files from one format to another.

*Your teams use different clouds. Was that an obstacle?* No. The text editor tool is available on every model through the Messages API, and the platform list is broad: the Claude API, Amazon Bedrock, Amazon Bedrock (bedrock-runtime), Claude Platform on AWS, both variants of Claude Models on Google Cloud (Anthropic managed and Google managed), and Microsoft Foundry.

*Who actually touches the files?* We do. It is a client-side tool, meaning it runs in the developer's environment. Claude requests an operation such as `view` or `str_replace`, our application performs it, and the outcome goes back in a `tool_result` block.

*What do you record about data handling in the tool catalog?* Two statuses. For zero data retention the tool is eligible, with the caveat that restrictions apply to Covered Models, and I always copy that caveat alongside the status. For HIPAA the status is Eligible. Both entries name the applicable endpoint, which is `/v1/messages` with the `text_editor` tool.